**Can I get a comment back after clearing an attestation?**

*I want to clear an attestation on the Security posture page in claude.ai and redo it. The comment on it is long. Does it survive, or could an Owner restore it afterward?*

It does not survive, and nobody can undo the deletion. Clearing an attestation deletes the comment that goes with it. The result is identical whoever does the clearing: an **Owner**, a **Primary owner**, a member whose custom role has **Owner access**, or a member with **Can manage** in a custom role's **Security posture** row. Asking an Owner to perform the clear for you won't preserve the text. If you want to reuse the wording, copy it before you clear. Members with **Can view** cannot clear attestations.